A `400` status from the Admin API endpoint `https://api.anthropic.com/v1/organizations/desktop_config` means that the server refused the document you sent. This endpoint reads and replaces the Claude Desktop Enterprise Admin Console configuration as one JSON document. A refused write stores nothing, so the configuration saved before the request stays in place. One cause is including `version`, `checksum`, or `updated_at` in the body, because a write accepts only `config`, `status`, `group_settings`, and `expected_version`.